Tomás is an Admin at an architecture practice that uses Claude. His director asked him to decide which employees may reach a real person at Anthropic when something goes wrong, and he wants to know whether he can make the change himself.

The setting he needs is Support contacts, which determines who can open tickets with Anthropic's human support team. Two conditions apply. First, Support contacts is available on the Claude Enterprise plan, so Tomás should confirm that the practice is on that plan. Second, the roles that can configure it are Primary Owner and Owner. Since Tomás holds the Admin role, he should pass the director's decision to one of the practice's Owners or its Primary Owner, who can set it up in organization settings.